Splitting on commas is how a university's office-hours bot currently separates the students joining a group session, and a second helper guesses at times written as "Tues 3ish". The developer would rather describe a proper list and proper timestamps up front.

Claude API tools declare their arguments in `input_schema`, a JSON Schema object, which can express both shapes. The `create_calendar_event` tool from the Claude Platform tutorial "Build a tool-using agent" writes its list argument, `attendees`, as an array whose `items` are email-formatted strings. Its timestamp arguments, `start` and `end`, are strings with the `date-time` format. Inside `properties`, the Python definitions are:

```python
"start": {"type": "string", "format": "date-time"},
"end": {"type": "string", "format": "date-time"},
"attendees": {
    "type": "array",
    "items": {"type": "string", "format": "email"},
},
```

Claude's arguments arrive as the structured `input` of the `tool_use` block, the part of the response that holds the call.